**Our poller sits idle most of the day. Can Anthropic poke us instead?**

*We run maybe ten Claude Managed Agents sessions a day on a self-hosted sandbox, and paying for a process that loops over an empty queue feels wasteful.*

Yes, switch to a webhook-triggered worker. In the Claude Console, define a webhook endpoint that listens for `session.status_run_started` events. When that event arrives, your handler starts the worker, which then polls the queue for work.

There are two conditions. Anthropic must be able to reach the endpoint, whereas an always-on poller makes only outbound HTTPS requests. You also need an SDK worker (Python, TypeScript, or Go), because the `ant` CLI worker can't be webhook-triggered. Prebuilt self-hosted workers are in beta on the Claude API and Claude Platform on AWS.